A backend developer named Tunde is adding a database column for the identifiers of the skills his logistics app looks up. He has seen one value, `skill_01JAbcdefghijklmnopqrstuvw`, and plans a fixed-width column plus a regular expression that rejects anything shaped differently.

That plan is fragile. In the Get Skill Version endpoint of the Claude API's beta Skills API, `GET /v1/skills/{skill_id}/versions/{version}`, the `skill_id` path parameter is a string that uniquely identifies the skill. The format and length of these IDs may change over time, so a check built around today's example could reject a valid ID later, and a narrow column could be too small for it.

Tunde should store the skill ID as a variable-length string, drop the pattern check, and pass the stored value unchanged in the `skill_id` position of the path.